`claude_tag_writes_not_enabled` is a `403` access error in the Claude Tag API, which is in beta for Claude Enterprise organizations only. It carries this message:

```text
changes through the Claude Tag API are not enabled for this organization
```

The organization can only read through this API. To learn what it is able to change, ask the Anthropic account team.